Proration on a Claude Team plan applies when an organization adds members or upgrades seats partway through a billing period. Anthropic charges the prorated amount immediately, and that amount covers the remainder of the period. In Anthropic's monthly example, which uses US prices without taxes, upgrading five Standard seats to Premium seats on January 15 is billed that same day for the 16 days left in January.